A quality engineer is asked to check a colleague's material selection. She receives only final totals and cannot tell how any number was reached or where it came from.

The comparison table specified by the trade-study-report skill in Claude for Manufacturing is laid out so that it can be reviewed. Options are the rows and criteria are the columns. Each cell shows the raw score, the normalized score and, for the winning combination of weights, the contribution to the total. The table gives the weighted total per option, ranked, and it cites the source of every score according to the skill's `matrix-and-scoring.md` reference. With that layout she can follow a material from its raw score on one criterion through to its share of the total, then look up the origin of any score she doubts.